One blocked skill is holding up a product launch, and a Primary Owner of a Claude Enterprise organization has an idea: switch off the misuse check for the afternoon, let the team work, then switch it back on and let it catch up.

The plan has two flaws. If skill and plugin security scanning is turned off, members can use skills and plugins that the scan blocked, not only the one she has in mind. And turning scanning back on doesn't start a scan of the versions added while it was off, so there is no catch-up for anything uploaded that afternoon.

A narrower route exists. As Primary Owner, she can allow the single blocked version where its banner shows the option. She should read the files first and allow it only if she trusts its source, because allowing applies to everyone in the organization who has access to it.